**Q: If I choose an advisor from inside a Claude Code session, will I have to redo it every time I start up?**

Usually not. Running `/advisor` with no arguments opens a picker listing the available advisor models, meaning the models that Claude can consult for guidance during a task. You can also name one directly:

```
/advisor opus
```

Claude Code confirms with `Advisor set to` followed by the advisor model name. The selection is saved to `advisorModel` in your user settings and persists across sessions. There are certain cases in which it applies to the current session only. The advisor is deprecated and turns off in January 2027.